A freight company's engineering team is building an agent that cleans up shipment spreadsheets by running code. One business unit works on AWS, another on Google Cloud, and the prototype calls Anthropic directly. Before committing, the lead wants to know whether all three groups can get hosted containers for their agents.

Claude Managed Agents covers them. Its API includes cloud environments, which are reusable configurations for the isolated Linux container that each session runs in. It is offered on three platforms:

- the Claude API
- Claude Platform on AWS
- Claude Models on Google Cloud (Anthropic managed)

The status is beta on each of the three, so no group gains a generally available release by its choice of platform. The team should check its offering against those exact names, and note that the feature requires the beta header `managed-agents-2026-04-01`.